**Summarizing automatically once a conversation gets large**

An overnight job at a logistics firm walks Claude through hundreds of shipment records in one conversation. Tomás, who wrote it, has been deleting old messages by hand to keep the history from overflowing.

Threshold compaction, a beta of the Claude API, does this for him. Compaction replaces earlier turns with a summary, and here it fires when the prompt crosses a token count he chooses. With the Python SDK, he adds the beta `compact-2026-01-12` and a `context_management` edit to his usual parameters, held in `request`:

```python
m = client.beta.messages.create(
    **request,
    betas=["compact-2026-01-12"],
    context_management={"edits": [{
        "type": "compact_20260112",
        "trigger": {"type": "input_tokens", "value": 50000},
    }]},
)
```

The API accepts no threshold below 50,000 tokens. The request that crosses the threshold writes the summary before answering, so that turn is slower, which costs little when nobody is waiting on the job.